A QA lead has a desktop-controlling agent that works some of the time and costs more than she expected. She wants to see how careful builders handle both problems in code.

The Computer Use Best Practices quickstart in Claude Quickstarts (anthropics/claude-quickstarts) demonstrates common patterns for computer-use agents that are more reliable and cost-effective. The patterns are explicit tool definitions, correct image sizing and pruning, prompt caching, server-side compaction, batched tool calls, a sandboxed shell, and trajectory recording. She can read it alongside Anthropic's computer-use best-practices guide, which it pairs with, at claude.com/blog/best-practices-for-computer-and-browser-use-with-claude. The project runs directly against the macOS desktop, so she should run it in a VM.